**Sizing the advisor's input from any language**

To approximate how much input a stronger model will read through Claude's beta advisor tool (`advisor_20260301`), send the same messages for counting with the advisor model as `model`. Over HTTP the endpoint is `POST /v1/messages/count_tokens`, and from a terminal the command is `ant beta:messages count-tokens`. Rust developers call `client.beta().messages().count_tokens()`, while Java uses `client.beta().messages().countTokens()`. PHP has `$client->beta->messages->countTokens()`. Go and C# share `client.Beta.Messages.CountTokens()`. TypeScript spells it `client.beta.messages.countTokens()`, and Python spells it `client.beta.messages.count_tokens()`.